**Where do Safety Cases end up for us to read, and can I unset that destination later if it gets noisy?**

They go to the bucket you select under **Safety Case and Transcript storage**, along with Transcripts. This workspace setting belongs to Enterprise Frontier Safeguards (EFS, in beta) on Claude Platform on AWS.

Unsetting it isn't possible while the workspace is on EFS: after you save a bucket there, you can't clear the setting. Moving to a different bucket starts with asking your Anthropic account team. Leaving it empty from the start doesn't work either. EFS requires a bucket there even if the Claude Console marks the setting as optional, and an empty value might make the save fail or leave Anthropic Human Review on.